**What is Harvey, and why does it show up on the Claude Marketplace?**

Harvey is a legal AI platform that is powered by Claude, and it is one of the products listed on the Claude Marketplace. Its listing carries the label "Legal AI platform | Powered by Claude" and pitches the product in one line: "Research, draft, and review legal work faster, with agents built for lawyers." Those three activities of researching, drafting, and reviewing are the core of how the listing positions Harvey, and the agents it refers to are aimed at lawyers specifically. The marketplace page includes a "Request to buy" option for organizations that want the product.